After changing how her webinar site draws its camera preview, front-end engineer Adaeze sees only an empty rectangle where the test video used to be.

Her site uses the Zoom Probe SDK, and the symptom is `diagnoseVideo` producing an error or a blank target. The target is the surface the video is drawn onto, and the renderer is the method that draws it. According to the troubleshooting guide in the Zoom plugin, in Anthropic's knowledge-work-plugins repository, the renderer option key and the target must both match the selected renderer:

| Renderer | Target |
|---|---|
| `video-tag` | HTMLVideoElement |
| WebGL, WebGL2, WebGPU | canvas or offscreen canvas |

Adaeze had switched from `video-tag` to WebGL2 and left the HTMLVideoElement in place. She needs to supply a canvas or offscreen canvas as the target and confirm that the renderer option key corresponds to WebGL2.